The daily renewal, the Argo CD Application, and resources applied with `kubectl apply` can all keep running after a compromised Claude Enterprise MCP tunnel's stack is stopped. Deal with them before deleting credentials:

- **Docker Compose:** the daily renewal is removed, unless the directory will be reused.
- **Argo CD:** an Application that you won't reuse is deleted, since automated sync would restore the Deployment.
- **`kubectl apply`:** the resources in this install's manifests are deleted from the cluster.

A tunnel whose banner read "This is a beta tunnel" never has its Helm values or Docker Compose directory reused.